After years as in-house counsel at a manufacturer, an attorney opens her own practice and now has several clients to keep apart. She wonders why Claude's employment tools never offered her separate files per client before. In the employment-legal plugin of Anthropic's claude-for-legal repository, matter workspaces, which keep each client's or engagement's context separate, are off by default. In-house users run at practice level only and never see them. There are two ways to turn them on. They are enabled at cold-start, the plugin's first-run interview (`/employment-legal:cold-start-interview`), for users in private practice. They can also be enabled by editing the `## Matter workspaces` section of the practice-level CLAUDE.md, stored at `~/.claude/plugins/config/claude-for-legal/employment-legal/CLAUDE.md`. Since she was first configured as in-house, the plugin's suggested route is `/employment-legal:cold-start-interview --redo` with a private-practice setting selected.